Personal conversation starters are kept apart from other talking points in a prep document built by Anthropic's `/pre-meeting` skill: they stay under Relationship Signals and appear only there. Plain-English points, anticipated client questions with suggested honest framing, and any available firm insights (trending topics across the firm, sentiment, referral opportunities) go later in the document, with the firm material separate from the household's "what changed". The Claude for Financial Advisors pre-meeting template heads that later part Talking Points & Anticipated Questions.